# Choosing how to observe requests in the Anthropic Rust SDK

A Rust application that calls the Claude API through the Anthropic Rust SDK, which is in beta, has three ways to watch its traffic. The right one depends on where the information should go.

**You want to read requests and responses while developing.** Use the built-in logging. The SDK writes its logs through the `tracing` crate, so your program needs a subscriber, the component that receives and outputs those logs. Install one, for example with `tracing_subscriber::fmt::init()`, and then set `RUST_LOG=anthropic=debug` when you run the program. Each request and response then becomes visible.

**Your application already uses OpenTelemetry.** Turn on the `opentelemetry-0_33` Cargo feature:

```bash
cargo add anthropic --features opentelemetry-0_33
```

With that feature enabled, every request produces a span, which the SDK emits to the tracer provider that your application registers. Registering the provider is your application's job. The `telemetry` entry in the crate's docs.rs reference covers the setup.

**You need your own logic or output format.** Write middleware, meaning code that runs around each request. Build it with `middleware::from_fn` and attach it with the builder's `middleware()` method:

```rust
let log = middleware::from_fn(async |request, next| {
    let response = next.run(request).await?;
    println!("{}", response.status());
    Ok(response)
});
let client = ClientBuilder::from_env().middleware(log).build()?;
```

| Need | Mechanism | What you supply |
| --- | --- | --- |
| See each request and response | `tracing` logs | A subscriber and `RUST_LOG=anthropic=debug` |
| One span per request | `opentelemetry-0_33` feature | A registered tracer provider |
| Custom code around requests | Middleware | A closure passed to `middleware::from_fn` |